**The `stream` argument of `messages.parse()`**

`messages.parse()` and `beta.messages.parse()` in the Anthropic Python SDK are helpers that take an output class through `output_format=` and parse the result, and they always make a non-streaming request. In `0.x` releases they also listed a `stream` argument, but it never worked: passing `stream=True` would crash. Version 1 of the SDK dropped the argument from both methods. Streaming belongs to the `client.messages.stream()` helper.

```python
# 0.x: accepted by the signature, but it crashed
client.messages.parse(..., output_format=Order, stream=True)
```